**Are our Claude Enterprise limits too tight for top users?**

*I suspect our spend limits are slowing down the people who get the most out of Claude. We're on usage-based Enterprise. Is there data to back that up before I ask for more budget?*

Check the chart under "Blocked by a spend limit" in Organization settings > Usage. It shows time at limit per active seat this month, both for all members and for your power users, defined as the top 10% by spend. The current month is plotted against prior months, with a forecast of where it's headed.

The chart also calls out which group or limit type accounts for the most time at limit. That shows where limits work as intended and where your most engaged users may need more headroom.